**Q: I'm new to Claude Code. A teammate told me every skill has to be approved before it can be used, but some of mine never ask. Is something broken?**

Nothing is broken, and your teammate's rule is out of date. Claude Code 2.1.19, released January 23, 2026, changed how approval applied to skills: a skill without additional permissions or hooks became allowed without requiring approval.

The condition matters. The change covered only skills that carry no additional permissions and no hooks. A skill that comes with extra permissions, or with hooks, was not part of that exemption. So when a plain skill goes ahead with no approval prompt, that matches the behavior introduced in 2.1.19.